**Q: Agent SDK, chat UI, users may paste screenshots and hit a stop button. Single prompt call or something else?**

Use streaming input. The Claude Agent SDK offers two ways to send input: a single-shot call, which passes one prompt string to `query()` and ends once Claude answers, and streaming input, which keeps the session open for more messages. An application that holds a conversation with Claude, such as your chat interface, belongs on streaming input.

Both of your requirements point the same way. Attaching images to a message and interrupting a response are things you do with streaming input. It is also the mode to choose if you want to switch the model or the permission mode while the session is running.